**Manifest problems that Claude Code reports when loading a plugin**

A field in a Claude Code plugin's `plugin.json` may hold the wrong type of value. A component path may point to something that isn't there, or lead outside the plugin root. A `monitors` entry, `lspServers` config, `channels` entry or `userConfig` option may contain a key that Claude Code doesn't know. Claude Code reports each of these when loading the plugin, and an author can see the same problem from the shell by running `claude plugin validate`, which answers `Validation failed`.